**Bulk job question: I have a 300 MB batch of Claude requests and a 300 MB file to upload. Will either one get bounced for size?**

The batch will, and the file won't. On the first-party Claude API, the Message Batches API (`POST /v1/messages/batches`, which processes large volumes of Messages requests asynchronously) accepts requests of up to 256 MB, so a 300 MB submission is over the line. The Files API (`POST /v1/files`, for uploading files to use across multiple API calls) accepts up to 500 MB, the largest request size limit on the first-party API. Going over either limit returns a 413 `request_too_large` error. Split the batch so that each request is 256 MB or smaller.